`/v1/organizations/workspaces/{id}/members` is the Claude Admin API path for the members of a single workspace, where `{id}` is the workspace ID. The Python SDK nests the accessor the same way, as `client.beta.organization.workspaces.members`, with the methods `add`, `list`, `update` and `remove`. In the `ant` CLI, the nesting is written with colons: `ant beta:organization:workspaces:members`, followed by one of those four verbs.